`usage` is the object that reports a thread's consumption in the example response of Get Session Thread (Amazon Bedrock), a beta Managed Agents endpoint of the Claude API. It covers active seconds, token counts, cache creation, list cost and server tool use. Note that `list_cost.amount` is a string.

```json
"usage": {
  "active_seconds": 0,
  "cache_creation": {
    "ephemeral_1h_input_tokens": 0,
    "ephemeral_5m_input_tokens": 0
  },
  "cache_read_input_tokens": 0,
  "input_tokens": 0,
  "list_cost": {
    "amount": "2500",
    "currency": "USD"
  },
  "output_tokens": 0,
  "server_tool_use": {
    "web_fetch_requests": 0,
    "web_search_requests": 3
  }
}
```